**My Playwright route matches `**/*`, so it catches all traffic, doesn't it?**

*I built a driver for the Claude browser toolset with `context.route("**/*", ...)` and consider interception finished.*

The pattern looks total, but it isn't. In a driver for the beta browser toolset of the Anthropic Python or TypeScript SDK, a request hook such as Playwright's `context.route` (the function the library calls before a request) has three blind spots:

- WebSocket handshakes
- Requests made by service workers
- Redirect hops

Handle them differently. For service workers, block them outright. For WebSocket handshakes and redirect hops, run your URL check in a hook that does see them. Interception still can't observe every request the browser makes, so also enforce an egress policy, a set of outbound network rules, on the browser's container.